**What's left of a credential once it's archived? Could I tell later which MCP server it was for, or read the token again? (Claude Managed Agents vaults.)**

You can tell which server; you cannot read the token. Calling `POST /v1/vaults/{id}/credentials/{cred_id}/archive` purges the secret payload, so the token is gone. The credential's key, meaning the field that identifies it, remains visible: `mcp_server_url` for an MCP credential, or `secret_name` where that is the key. To see the archived record in a list of the vault's credentials, pass `include_archived=true`, since archived entries are excluded by default. This applies to the vaults beta, which requires the `managed-agents-2026-04-01` header.